A fallback entry for Claude Opus 4.8 needs review in any application whose fast mode requests (those with `speed: "fast"`) can fall back to that model. Fast mode was removed for Claude Opus 4.8 on November 30, 2026, so the item to check is the `speed` setting in the entry. The check matters both for server-side fallback and for fallback through the SDK middleware.